**Is the clock for row 11 tied to `attested_at` too? I'm coding the wait in our Compliance API Security posture check.**

No, that anchor belongs to row 10, where the endpoint shows an attestation and your SIEM lacks its activity. Row 11 applies when the entry has `status` `failed` and `current_value` `null`, and your newest stored activity is absent or has a value other than `control_failed`. It means that your store lacks an attestation as Failed (`control_failed`).

Its 15 days count from the first run that shows the `failed` status. Read the Activity Feed again, and store and flag a placeholder only if nothing arrives in that time. On your first run for the organization, store it at once with no review.